Before launching a webinar booking app, product lead Samuel asks his developers for a short checklist that makes the app's Zoom sign-in safe. He wants to know which measures to look for.

The zoom-oauth skill in the partner-built Zoom plugin (anthropics/knowledge-work-plugins) points to three measures for securing a Zoom OAuth implementation. The first is PKCE (Proof Key for Code Exchange), which secures public clients such as mobile apps and single-page apps that cannot keep secrets; see `concepts/pkce.md`. The second is the state parameter, a random value checked on the callback, which protects against CSRF; see `concepts/state-parameter.md`. The third is token encryption at rest, shown in `examples/user-oauth-mysql.md#token-encryption`.

Samuel's checklist therefore has three questions: whether any public client uses PKCE, whether the callback verifies state, and whether stored tokens are encrypted.